# Version reference: temp-directory error messages in older Claude Code releases

Claude Code writes command output to files in its temp directory, and the errors about those files changed over several releases. Use the wording you see to match an older installation to the right recovery.

**Before v2.1.260.** The Bash result `task output swap refused`, which reports that an output path no longer leads to the file Claude Code created, sometimes appeared with no link or moved directory involved. Moving to v2.1.260 or later is one remedy.

**Before v2.1.305.** A command that couldn't start on a full disk returned the operating system's error text and nothing more, for example:

```text
ENOSPC: no space left on device, open <path>.output
```

**Before v2.1.309.** The disk messages were worded this way, where `<dir>` is the temp directory:

- `Your disk quota is full on the filesystem with Claude Code's temp directory <dir> (EDQUOT)`
- `The filesystem with Claude Code's temp directory <dir>, or your disk quota on it, is full (ENOSPC)`
- `Command output was lost: the temp filesystem at <dir> is full`, or the variant ending `is out of inodes`
- `The command was not started: this computer's disk is full (ENOSPC), so the file that captures command output could not be created. Nothing ran.`, also seen with `(EDQUOT)`

The last form gave no directory. For it, look at the volume holding your system temp directory, such as `/tmp`, or at the directory configured in `CLAUDE_CODE_TMPDIR`.

Recovery for the messages from before v2.1.309 matches the current steps: free space, inodes, or quota on that volume, or restart with `CLAUDE_CODE_TMPDIR` on a volume with room, then have Claude run the command again.